Behind on three classes, Sofia has not opened tomorrow's Property case. She hopes to type its name, get the holding in a sentence, and skip the reading.

The `cold-call-prep` skill, in the Law Student plugin of Anthropic's claude-for-legal repository, lists both hopes among the things it does not do. It does not replace reading the case. In its words, "If you haven't read it, the skill can't help you — questions require text you've absorbed." It also does not give the case's holding without asking the student first. The skill calls this the drill-me pattern: "I ask, you answer." In practice Sofia has to read the case first, and then Claude asks her for the holding and waits for her to state it.